A recipe publishing platform walks a local folder and collects names like `drafts/soup.md`. The developer plans to pass those strings unchanged as the locations where each draft should appear for an editing agent.

One adjustment is needed first. In Claude Managed Agents (beta), the `mount_path` that positions a file in the session's sandbox should be an absolute path, starting with `/`. In Python, with `file` already uploaded through the Files API, she adds the leading slash:

```python
relative = "drafts/soup.md"
resources = [
    {"type": "file", "file_id": file.id, "mount_path": "/" + relative},
]
```

Absolute here describes how the path is written. It is still rooted under the session's uploads directory, so `/drafts/soup.md` ends up at `/mnt/session/uploads/drafts/soup.md`.